**Q: How do I confirm that my Agent Battle bot server works end to end before the workshop?**

Run the acceptance test for the bot in anthropics/cwc-workshops. It starts the Minecraft server and the bot, waits 30 seconds for world generation and bot spawn, and checks that the inventory is empty. It then mines three oak logs and crafts oak planks, checking the inventory after each step:

```bash
./bot/server.sh &
node bot/bot.js &
sleep 30   # wait for world gen + bot spawn

curl -s :8088/state | jq .inventory                                    # → []
curl -s -XPOST :8088/action -H 'content-type: application/json' \
  -d '{"name":"mine_block","args":{"name":"oak_log","max":3}}'
# watch http://localhost:3007 — bot walks to tree, punches
curl -s :8088/state | jq .inventory                                    # → oak_log x3
curl -s -XPOST :8088/action -H 'content-type: application/json' \
  -d '{"name":"craft_item","args":{"name":"oak_planks"}}'
curl -s :8088/state | jq .inventory                                    # → oak_planks present
```

The test passes when the inventory goes from empty to 3 `oak_log`, and then contains `oak_planks`.